Zero data retention (ZDR) extends to Resumable Messages, the Messages API beta on select Claude models that pauses a long response and continues it in a later request. The eligibility has two limits. The model used for the turn keeps its own data retention requirements, which still apply. Message threads and Message Batches remain ineligible for ZDR, and using Resumable Messages with them changes nothing about that.